A nightly job that Hana set up to summarize open bugs fails with a report that her `bug-digest` skill was not found. The same `/bug-digest` works every time she types it in Claude Code in her terminal.

Her job is a cloud scheduled task, and the skill, a folder with a `SKILL.md` file of instructions, exists in just one place:

```text
~/.claude/skills/bug-digest/SKILL.md
```

Each run of a cloud scheduled task starts as a fresh cloud session, and cloud sessions don't read `~/.claude/skills/` on her machine. When the task invokes a skill that exists only there, Claude Code reports that it was not found.

Hana has two fixes. She can enable the skill for her claude.ai account, although some sessions in a self-hosted environment don't load account skills. She can instead commit it to the repository's `.claude/skills/`.